**What is `user.define_outcome` for?**

*Spotted this event name in a teammate's Claude Managed Agents code. I guessed it's just a fancier way to send a prompt. Is it?*

It does something different from sending a prompt. A `user.define_outcome` event starts a rubric-graded iterate loop in the session, meaning a loop of iterations graded against a rubric (a set of criteria for judging the work). An ordinary user message is sent with `user.message` instead.

Delivery works the same way for both. Your teammate's code posts the event to `POST /v1/sessions/{id}/events`, or passes it in the `events` list of `client.beta.sessions.events.send` if it uses the Python SDK.